**Effort sweep, defined**

An effort sweep is a controlled cost test on the Claude API. One sample of requests is replayed at each effort level, and pass rate and mean cost are compared between levels. A single model serves every cell (one level's run of the sample), and the requests match byte for byte apart from `output_config.effort`. Two cells might differ only in this way:

```json
{"output_config": {"effort": "medium"}}
```

```json
{"output_config": {"effort": "high"}}
```